**Answering "Who owns this account?" from Common Room data**

Account ownership is answered from two things: the linked CRM records and the custom field that stores the owner. In Common Room the first is `profiles` and the second is one of the `cf_*` fields, a family of CRM and other custom fields that also covers values like stage and ARR. Looking up objectType `CustomField` gives the IDs of those fields. This mapping is set out for Claude in `account-research`, a skill within the partner-built Common Room plugin.